**Which plugin name does `enabledPlugins` go by when the names differ?**

*Our internal Claude Code marketplace lists a plugin as `team-deploy`, while the `plugin.json` that the author ships calls it `deploy-tools`. I'm going through `enabledPlugins` in our settings. Which of the two should I expect there?*

Expect `team-deploy`. If a marketplace entry lists a plugin under a `name` that differs from the one in the plugin's `.claude-plugin/plugin.json` manifest, the `enabledPlugins` setting refers to it by the entry's name. That holds whether the entry's `strict` field, the switch for letting an entry add components, is `true` or `false`.

The manifest name still has a job. Claude Code namespaces the plugin's components under it, so in your case they sit under `deploy-tools` even though `enabledPlugins` knows the plugin as `team-deploy`.